**Why several `tool_use` blocks arrived at the same moment**

When a client of the Claude API receives a group of `tool_use` blocks for the same tool in one response, the cause can be parallel code running in the code execution environment. That happened in a Claude Cookbook example from November 24, 2025. Asked about Q3 travel spending, `claude-sonnet-4-6` wrote Python that built one `get_expenses` task for every team member and awaited them all at once:

```python
expenses_results = await asyncio.gather(*expense_tasks)
```

Those concurrent lookups came back to the client as one batch. Letting Claude's code invoke tools this way is called programmatic tool calling, or PTC.